Two fixes exist when a plugin bound for a Claude Enterprise organization's library marketplace contains a skill named the same as an organization skill. One changes the plugin: give the bundled skill a different name. The other happens in claude.ai, where the organization skill can be removed. Until one is done, the Plugins API rejects the create request, `POST /v1/organizations/plugins`, with status `409` and the code `skill_name_taken`.